A Datadog account on the EU, AP1, or AP2 site can't use the plain "Datadog" entry in Claude Tag, which points to US1, because keys work only on their own site. If the account's API host is `api.ap1.datadoghq.com`, choose Datadog (AP1). The host `api.ap2.datadoghq.com` calls for Datadog (AP2). An account served by `api.datadoghq.eu` needs the Datadog (EU) entry.